SEP-1850, the Model Context Protocol (MCP) process proposal created on 2025-11-20, sets the body outline that each SEP markdown file must include. A SEP is a proposal stored in the MCP specification repository, and its seven required headings are:

```markdown
## Abstract

## Motivation

## Specification

## Rationale

## Backward Compatibility

## Security Implications

## Reference Implementation
```

Having reached Final status, SEP-1850 is a historical record and omits any protocol changes made afterward.